**Which workaround for Auto mode review failures keeps working once the built-in safety check is gone?**

Disable two settings together in Claude Desktop on third-party (3P): **Allow Auto mode** (`autoModeEnabled`) and **Server-side Auto mode checks**. After changing them, have users quit and reopen Claude Desktop. These steps stop the failures caused by an LLM gateway or its provider rejecting Auto mode review requests, even after the built-in safety check ends.

The cost is that turning off **Allow Auto mode** removes Auto mode from both tabs, Code and the Claude tab. By comparison, setting only `inferenceGatewayAutoModeServerChecks` to `false` works just until the built-in safety check ends. Use this as a stopgap until the gateway meets the review's requirements.